A stock footage company's founder spots one of her clips in an advertisement and wants it pulled immediately. She hasn't checked whether a colleague sold the advertiser a license last year, and she asks what could go wrong if the request turns out to be mistaken.

The takedown skill in the ip-legal plugin of `anthropics/claude-for-legal` addresses this in its loud gate, the warning shown before a DMCA takedown notice is finalized. The gate says that 17 U.S.C. §512(f) creates liability for knowing material misrepresentations. It adds that sending a takedown on material that is in fact licensed, owned by someone else, or fair use "is the fact pattern §512(f) was written for."

Her unchecked license falls under the first of those three cases if it exists. The gate asks her to confirm that she has checked licenses, grants and any prior consents before the notice leaves.